**The `owner` and `created_by` fields of a Plugin**

`owner`, on a Plugin object in the Claude Plugins API (Claude Enterprise only), has `type: "organization"` when the Plugin lives in a plugin marketplace that the organization owns. It has `type: "user"` plus a `user_id` when the Plugin lives in that member's personal plugin marketplace. `created_by` records who made the Plugin: a user actor, or an `api_actor` whose `api_key_id` identifies an Admin API key in the same form that the Compliance API activity feed uses. It is null when no creator is recorded.